**Is asking for periodic updates enough on Claude Fable 5.2?**

*Added "give status updates" to my Claude Fable 5.2 agent prompt. Anything else to cover for visibility?*

Yes, cover the very start of the turn too. Claude Fable 5.2 has two separate gaps in tool-heavy work. Over a long run of tool calls it sometimes writes few progress updates, which your line addresses. It might also make its first tool call without telling the user what it is about to do, and the fix for that is to ask for an opening line. Request both:

```text
Before your first tool call, say in one line what you're about to do.
Then give regular updates as you work.
```

For more, see "Keep users informed during long turns" in the Claude Fable 5.2 guide.